Quotes for rooftop solar installs pause until a surveyor supplies measurements. In testing, a failure just after submission sometimes leaves the agent asking for input and sometimes leaves it out of retries, and the developer wants a rule.

Claude Managed Agents (beta, header `managed-agents-2026-04-01`) has one for sessions with async tools, where scripts make the agent's tool calls. It covers an `exhausted` error (a `session.error` with `retry_status` of type `exhausted`) from outside a model request that comes as a thread starts to run again:

- The thread was at `requires_action` and a call still waits on the developer: it idles with `requires_action` again, scripts stay open, and the input stays unread until the next input.
- The developer answered the last waiting call, or the server was resuming work on a `running` thread: it idles with `retries_exhausted`, and the open scripts end when the thread next runs.